`vault.yaml` in the Sentry autofix quickstart for Claude Managed Agents describes a vault, the resource through which the Sentry MCP credential is attached to sessions. The `ant apply` command may be unable to tell what kind of resource the file is, for one of two reasons. Either the file has lost this line:

```yaml
type: vault
```

or the installed `ant` CLI is older than 1.34, the first release whose `ant apply` manages vaults. Restoring the line or upgrading `ant` fixes it.